**Report and Model Compared: Valuation and Scenarios in the Initiating-Coverage Checklist**

Anthropic's anthropics/financial-services repository includes an initiating-coverage skill in its equity-research plugin. The skill's quality checklist places separate demands on the written DOCX report and the XLS financial model, then requires the two files to agree.

| Topic | XLS model | Written report |
|---|---|---|
| Scenarios | Bull/Base/Bear scenario analysis | 1,500-2,000 words of scenario analysis |
| Detail per case | Not itemized | Bull: specific parameters and catalysts; base: detailed rationale; bear: specific triggers |
| Likelihood | Not itemized | A probability assessment for each scenario |

The model carries the valuation arithmetic. It includes a complete discounted cash flow (DCF) model with all calculations shown, a weighted average cost of capital (WACC) calculation with all its components, and a terminal value calculation. It also holds a comparable companies analysis of 5-10 companies, a precedent transactions analysis of 5-10 deals, and two sensitivity tables.

Functional rules apply to the workbook too. The DCF links to the assumptions and projections, and changing one assumption updates the entire model. Sensitivity tables work dynamically, all important cells and ranges have names, and circular references and errors are absent.

The files meet at a check labeled critical: numbers must match exactly between the DOCX and the XLS. That covers valuation numbers and the price target as well as revenue, EPS, margin percentages and all projected years. The stated verification method is a spot check of 10-15 key numbers across the two files.